**Just confirming: in the claude-for-manufacturing plugin, a breakdown with a safety issue goes to the top of the daily report even if it was short?**

Correct. The downtime record carries `safety_flagged`, a required boolean that defaults to nothing. The `breakdown-diagnosis` skill must surface a safety implication before any diagnosis, and the downtime record contract says that this ordering has to survive the handoff to the next skill. In its words, "a safety-critical stoppage cannot arrive in a production report as an ordinary line ranked by minutes." The consuming skill, `daily-production-report`, therefore leads with such a stoppage instead of placing it according to its duration.